A studio's lead developer has inherited a sprawling real-time graphics project and wants it organized into modular parts, each with its own controls. He asks which part of his Claude tooling deals with structure.

In the TouchDesigner plugin for Claude, that is the td-comp-architecture skill. Its subject is component design, and its description lists five topics: baseCOMPs, extensions, custom parameters, parent shortcuts and modularity. His wish for separate parts corresponds to modularity, and the controls for each part correspond to custom parameters.

The skill is meant to be used "when creating COMPs or structuring projects," where COMPs are the components being designed. His reorganization is a case of structuring a project, and it would meet the first condition too wherever new COMPs get created. As on any TouchDesigner task, td-general is meant to load before it.